Bring Your Own Agent (BYOA) is a monday.com capability that makes it possible for Claude Managed Agents to join the monday platform. Once there, an agent that one person has built can become a teammate the whole team can mention and assign work to. An August 2026 claude.com article names BYOA among four ways customers use Claude inside monday.com.